scVelo serves as the comparison method in the veloVI reference of the scvi-tools skill in Anthropic's bio-research plugin. Standard scVelo (`scv`) is run in dynamical mode, its velocity graph is computed, and two streamline plots are drawn side by side. The veloVI plot is selected with `vkey="veloVI_velocity"`.

```python
scv.tl.velocity(adata, mode="dynamical")
scv.tl.velocity_graph(adata)

fig, axes = plt.subplots(1, 2, figsize=(12, 5))

scv.pl.velocity_embedding_stream(
    adata, basis="umap", ax=axes[0], 
    title="scVelo", show=False
)

scv.pl.velocity_embedding_stream(
    adata, basis="umap", vkey="veloVI_velocity",
    ax=axes[1], title="veloVI", show=False
)

plt.tight_layout()
```